**`allowed_domains` and `blocked_domains` for `web_fetch`**

`allowed_domains` and `blocked_domains` are optional string arrays on the Managed Agents `web_fetch` tool override, an entry in the `configs` of `agent_toolset_20260401`. With `allowed_domains`, the tool fetches only URLs whose host is a listed domain or a subdomain of one. With `blocked_domains`, it never fetches URLs on a listed domain or its subdomains. The two cannot be combined. Both belong to the Claude API's beta Create Agent endpoint, `POST /v1/agents` (header `anthropic-beta: managed-agents-2026-04-01`).

```json
{"name": "web_fetch", "allowed_domains": ["docs.example.com"]}
```